**`BetaUserProfileEnforcementAction`**

`BetaUserProfileEnforcementAction`, in Anthropic's beta User Profiles API, is a limit that Anthropic has placed on the entity a user profile represents and has not yet resolved. It is one of two variants:

```
BetaUserProfileEnforcementAction = BetaUserProfileEnforcementActionRestriction or BetaUserProfileEnforcementActionBan
```

The `type` field tells them apart, with the value `restriction` or `ban`. More types may be added, and a caller that meets a `type` it does not recognize should read it as `restriction`.